**The toolUse key as a tool-use signal (Python, Claude on Amazon Bedrock)**

The `toolUse` key marks the content part in which Claude on Amazon Bedrock requests a tool, so its presence in the returned parts list shows that Claude wants a function run. This check is useful when your code does not expose the top-level `stopReason` field, whose value `"tool_use"` signals the same thing. In Python:

```python
response = client.converse(**params)
parts = response["output"]["message"]["content"]
wants_tool = any("toolUse" in part for part in parts)
```